A reply to a complaint looks like attentiveness when it arrives quickly and like damage control when the very same text shows up a month late. That difference in how readers judge the business is the reason for a recommended window of a couple of days for answering negative reviews. The recommendation belongs to review-reputation, one of the skills in the Small Business plugin that Anthropic publishes in anthropics/knowledge-work-plugins on GitHub.